Competitor figures change, but the instructions around them can stay fixed. To write a Claude prompt that way, state the role and task at the top, reserve a spot for the input, and put the sample output below it. Anthropic's market-intelligence prompt starts with "As a Market Intelligence AI, your task is to analyze data about our competitors" and shows its example format only after the input's position. The reserved spot that turns the prompt into a template is a placeholder wrapped in tags:

```text
<data>
{{DATA}}
</data>
```